**`BetaManagedAgentsEventParams::user_message` in Rust**

`user_message("...")` constructs a user turn for a Claude Managed Agents session, which is a beta feature. The constructor only builds the event. Delivery takes an `EventSendParams` that names the session and lists the events, passed to `send` on the handle from `client.beta().sessions().events()` and then awaited. The `client.beta()` methods add their beta header themselves.

```rust
use anthropic::types::beta::sessions::events::{BetaManagedAgentsEventParams, EventSendParams};

let events = client.beta().sessions().events();
let event = BetaManagedAgentsEventParams::user_message("Add tests for the date parser");
events
    .send(EventSendParams::builder().session_id(&session.id).events([event]).build())
    .await?;
```